Two hundred tour descriptions need updating before the season opens, and the content editor at a travel company has each one in several language and regional versions. Opening every entry one at a time would take up most of her month.

If the site runs on Webflow, she can hand this kind of work to Claude. Webflow's Claude Marketplace listing includes "Manage content with Claude" among the things users can do, and describes it as creating, editing, and publishing CMS content in bulk across locales. CMS content means the entries stored in the site's content management system, and locales are the language or regional versions of a site. All three steps are covered, so new tours can be created, existing descriptions edited, and the results published, in bulk and across her locales.